**Comparison: weak and strong statements about leads in the growth-pulse skill**

The gotchas file of the growth-pulse skill, part of Anthropic's small-business plugin, sets bad report lines against good ones. Three pairs are compared below.

| Topic | Bad line | What the good version does |
|---|---|---|
| Channel volume | "Paid social drove 47 leads, up from 29. Recommend increasing budget 50%." | Notes that cost per lead rose from USD 31 to USD 68 as spend tripled and says "That's saturation, not scale." |
| Campaign return | "Paid social return: 3.4x" | Gives spend, leads and cost per lead, and says revenue attribution is unavailable |
| Wording | "Top-of-funnel velocity improved while MQL-to-SQL conversion degraded." | "More new leads came in than last month, but fewer of them turned into real opportunities." |

The first bad line mistakes saturation for growth. Spend and cost per lead (spend divided by leads) rising together show a channel exhausting its audience, and the file ranks advising more spend in that situation as the most expensive wrong call the skill can make.

The second assigns untraceable revenue by guesswork, in this case by crediting paid social with every new customer of the month. The resulting return appears authoritative but is fiction, and budgets shift because of it. The better answer explains the cause, that the CRM (customer relationship management system) isn't capturing source on closed deals, and suggests turning on source tracking. The file's principle: "An honest gap with a fix is more useful than a confident fake number."

The third is accurate but uses marketing jargon. The skill's readers are owner-operators who are often the entire marketing department, and funnel-speak makes the report feel written for someone else.